**Overriding some browser members while others keep defaults**

To adjust one member of the browser tool family in a beta Claude Messages API request, a developer supplies an override under that member's name and does not need to list the rest. Every member without a key falls back to its own defaults. When nothing needs overriding, an empty object, a `null` value and a missing field have the same effect. The field that works this way is `configs` on the `browser_toolset_20260801` entry.

```json
{"type": "browser_toolset_20260801", "configs": null}
```